To tell an error sent back by the Claude API apart from other failures in Rust, match on the result of the call instead of passing it up with `?`. In Anthropic's `anthropic` crate, which is in public beta, the pattern `Err(CallError::Api(e))` catches the API's errors and gives access to the status through `e.status()`. A catch-all `Err(e)` after it takes everything else. The type behind both arms is `CallError`, imported from the crate root.

```rust
use anthropic::CallError;

match client.messages().create(params).await {
    Ok(message) => println!("{}", message.text()),
    Err(CallError::Api(e)) => eprintln!("API status: {}", e.status()),
    Err(e) => eprintln!("{e}"),
}
```